**Blocking a prompt before its shell commands run**

Marek maintains a build team's Claude Code setup. He wrote a check that rejects certain prompts during a release freeze, and he wants a rejected custom slash command to run nothing at all, including the shell commands embedded in it.

A `UserPromptSubmit` hook is the kind of hook that can block a prompt. Claude Code 2.1.299 (October 14, 2026) changed these hooks to run before a skill or custom slash command expands. A hook that blocks the prompt therefore also stops its embedded shell commands.

Where Marek defines the hook matters. Since the same release, a `UserPromptSubmit` hook in a skill's own front matter first runs on the prompt after the one that invokes the skill. Such a hook does not see the invoking prompt, so he can't rely on it to block the skill's own invocation.